# Glossary: the names a Rust error handler for the Claude API relies on

Four names in the `anthropic` crate, the official Rust SDK for the Claude API, cover most error handling. The SDK is in beta, so a minor release can change its interface.

**`CallError`.** The enum in the `Err` side of a request such as `client.messages().create(params).await`. Its variant is the first thing to test. `CallError::Api` holds an API error, and `CallError::Timeout` holds a timeout.

**`ApiErrorKind`.** The category of an API error, obtained from `error.kind()`. `ApiErrorKind::RateLimit` is one value. It is imported from the crate root, alongside `CallError`.

**`ErrorCode`.** The finer identifier, found at `anthropic::error::ErrorCode`. Where a kind names a class of problem, a code singles out one failure, for example `EnforcedSpendLimitReached`.

**`error_code()`.** The method on an API error that exposes the code. Its result is compared with an optional reference, so the right-hand side needs both `Some` and `&`:

```rust
use anthropic::ApiErrorKind;

// `error` is the value inside CallError::Api
let rate_limited = error.kind() == ApiErrorKind::RateLimit;
let spend_limit_hit =
    error.error_code() == Some(&anthropic::error::ErrorCode::EnforcedSpendLimitReached);
```

One thing is missing from this list on purpose: the message text. Printing `{error}` is fine for a log line or terminal output, but the wording is never a basis for branching. Decisions belong to the `CallError` variant and, for API errors, to `kind()`, with `error_code()` added when one exact failure needs its own treatment.